Project instructions in Claude apply to every chat started in the project. An example set for a sales territory project reads:

```
State a fact or figure about an account only if it is in a project file, my email, or the CRM, and put the source and its date beside it. Mark anything else as unconfirmed.
Keep internal numbers such as pipeline coverage, deal size, forecast category, and discount limits out of anything a customer could read. Don’t send or update anything without asking me first.
```

Copy them into the project and change the details to match your team.